A junior analyst at a small advisory firm inherits a workbook from a colleague who left. The profit figures are half entered, the asset and liability sheet is mostly empty, and nothing ties to the cash movements yet. She wants the gaps filled and the three sheets connected.

Anthropic's GitHub repository anthropics/financial-services holds a skill for this job, called 3-statement-model, at `plugins/agent-plugins/model-builder/skills/3-statement-model/SKILL.md`. It completes and populates integrated financial model templates, with proper linkages between the Income Statement (IS), Balance Sheet (BS) and Cash Flow Statement (CF).

Requests to fill in, complete or populate a 3-statement model template trigger the skill, and a partially filled IS/BS/CF framework like hers is one of the cases it names. The repository's README notes that its agents draft work product for review by a qualified professional.